Marisol teaches an evening programming course and prepares her exercises with Claude. A colleague told her there was an add-on that supplies current library documentation to AI models, but she could not remember where to find it or how to attach it to Claude.

The add-on she was looking for is Context7. It has a listing in the Claude marketplace at claude.com/marketplace/plugins/context7-connector, where its tagline reads "Up-to-date docs for LLMs and AI code editors." An LLM is a large language model, so the tagline names two audiences: the models themselves and the AI code editors that people write software in.

To get it, Marisol opens that address and selects "Add to Claude" on the listing. The link opens in a new tab.